# Explainer: what changes if you opt out of the computer use classifiers

Developers who run Claude's computer use tool get an automatic safety layer, and they can ask to have it removed. The decision is easier once the layer's job is clear.

**The threat.** The tool returns screenshots of a desktop, and those can contain text written by anyone. Prompt injection happens when such text acts as a command. In some circumstances, instructions on a webpage or inside an image win out over the developer's instructions or cause errors. Anthropic trains the model to resist this, yet isolating Claude from sensitive data and actions is still necessary.

**The layer.** Classifiers scan the tool's output automatically. When one spots a potential injection, it steers the model to check, before acting, whether the instruction really came from the developer.

**The reason to opt out.** That behavior isn't ideal everywhere. A workflow with no human in the loop is one example. To turn the classifiers off, contact support at https://support.claude.com/en/.

**What stays the same.** Four precautions matter even with the classifiers in place:

1. Run the desktop in a dedicated virtual machine or container with minimal privileges, which helps prevent accidents and direct attacks on the system.
2. Allow internet traffic only to a list of approved domains, so less malicious content is reachable.
3. Withhold sensitive data such as account logins to prevent information theft.
4. Have a person confirm consequential decisions and anything requiring affirmative consent, including financial transactions, terms of service and cookies.